A page of a very large local session (one that runs on a user's machine) can be too large for the Claude Compliance API to read. The resulting 400 comes from a single endpoint, `GET /v1/compliance/apps/sessions/local/{session_id}/messages`. Its `invalid_request_error` type does not distinguish it from other bad requests, and its wording may change over time. A client recognizes it by checking whether `error.details.error_code` equals `transcript_page_read_limit_exceeded`.